On Monday, a developer writing a subtitle-cleanup tool for indie filmmakers saved her `ant` CLI access token in a shell variable and used it for a few `curl` calls to the Claude API. It is now Thursday, the terminal tab is still open, and she suspects the saved value is too old. She starts wondering how to check its age before each call.

She can skip the check by asking the CLI for the token each time. `ant auth print-credentials --access-token` looks at the active profile's access token, and if that token is expired or near expiry, the command refreshes it first and then prints it. Her variable holds whatever was printed on Monday. Command substitution inside the header runs the command at request time instead:

```bash
-H "Authorization: Bearer $(ant auth print-credentials --access-token)"
```